**Q: Trying to understand how speed and data retention interact on the Claude API. If one request runs fast and the next runs standard, is ZDR treated differently?**

No. Zero data retention (ZDR) applies regardless of the speed setting, and fast mode is ZDR eligible. The reason is that fast mode uses the same Messages API endpoint with faster inference: adding `speed: "fast"` gets you up to 2.5x higher output tokens per second from the same model, at premium pricing. A fast request and a standard request therefore stand the same way with respect to ZDR.

There is one caveat. Restrictions apply to Covered Models, so check whether the model you're calling is a Covered Model and what those restrictions are.